Forty requests per minute is as fast as an organization can fetch flagged messages on Claude Models on Google Cloud (Anthropic managed) or Claude Platform on AWS. A job that saves 100 messages from newly arrived Safety Cases therefore has to spread its reads over more than two minutes, because anything past the fortieth read in a minute gets a 429 error. This is the message-read rate limit of Anthropic's beta Safety Cases API on those two platforms.